**Q: I heard you need an extra setting before Claude Code's telemetry includes the text of what people typed. True?**

True, according to the Claude Code ROI guide in Anthropic's claude-code-monitoring-guide repository. Prompt data lives in the `claude_code.user_prompt` events of Claude Code's OpenTelemetry logs, and capturing the actual prompt content requires setting `OTEL_LOG_USER_PROMPTS=1`. The guide's example query, written in pseudocode, pulls the last 30 days of events and selects four fields: the user's account UUID, the prompt, its length and the event timestamp.

```
userPromptEvents = query {
  from: claude_code.user_prompt
  select: [user.account_uuid, prompt, prompt_length, event.timestamp]
  where: event.timestamp >= now() - 30d
}
```

The guide uses these events as the input for prompt analysis with Claude Haiku.